The `wait` action of the Claude Messages API computer toolset waits for a specified length of time. Its tool-use block is `ComputerWaitToolUseBlock` and its input type is `ComputerWaitInput`. The input's `duration` field is a number of seconds, with a maximum of 300. An input asking for a ten-second wait is written as follows:

```json
{
  "duration": 10
}
```